**Which PandaDoc tools does Claude get for finding documents and reading what's in them? Exact names, please.**

The PandaDoc connector's listing in the Claude Marketplace names six tools for reading and finding documents:

```
pandadoc_documents_status_get
pandadoc_documents_details_get
pandadoc_documents_summary_get
pandadoc_documents_content_get
pandadoc_documents_list
pandadoc_documents_search
```

Four names end in `_get` and refer to a document's status, details, summary and content. The remaining two, `pandadoc_documents_list` and `pandadoc_documents_search`, are for listing and searching documents. Keep `pandadoc_documents_status_get` apart from the similarly named `pandadoc_documents_status_change`, which the connector also lists; the first is for getting a status and the second for changing it. These six make up part of the eleven tools on the PandaDoc listing.